A finance director at a manufacturing company has funded a small trial of AI coding tools. The engineering manager now asks for more time to prepare before the tools reach every team, and the director wants to know what the company can expect in return for waiting.

Anthropic addresses this in its article "How to scale agentic coding across your engineering organization," which covers agentic coding tools such as Claude Code that work through multi-step tasks. It says the path from pilot to production requires patience and systematic planning. The foundation to invest in consists of a focused pilot group, internal expertise and supporting infrastructure, followed by deliberate expansion. According to Anthropic, organizations that invest in this foundation tend to see three returns: faster development, higher engineer satisfaction, and capacity to tackle previously difficult projects. Anthropic describes these as a tendency.